**Q: What is `--api-key-stdin` for in the `ant` CLI, and does it play by the same rules as `--profile`?**

A: It overrides your Claude API key for a single run. Pass `--api-key-stdin`, pipe the key to the command, and that one run uses the piped key in place of the usual one. The override doesn't carry into later commands.

As for profiles (the named sign-ins that `ant` stores), the latest version of `ant` has a set of request rules for them: which credentials `--profile` ignores, which base URL it picks, and when a signed-out or nonexistent profile makes requests fail. All of those rules hold only when you don't pipe a key or token to the command, so don't count on them for a piped run.